**`claude-opus-4-8`, `claude-opus-4-7`, `claude-opus-4-6` and `claude-sonnet-4-6`**

`claude-opus-4-8`, `claude-opus-4-7` and `claude-opus-4-6` are the Agent Platform API model IDs for Claude Opus 4.8, Claude Opus 4.7 and Claude Opus 4.6. `claude-sonnet-4-6` is the ID for Claude Sonnet 4.6. On Claude Models on Google Cloud (Google managed), all four are written without a date suffix. That sets them apart from IDs such as `claude-opus-4-5@20251101`, the dated ID of the deprecated Claude Opus 4.5.